**`Anthropic::BaseTool`**

`Anthropic::BaseTool` is the class you subclass to define a tool in the Anthropic Ruby SDK. The class body has three parts. `doc "..."` describes the tool. `input_schema` attaches an `Anthropic::BaseModel` subclass that defines the tool's input, and it must be specified. The `call` method holds the tool's implementation and receives the input.

```ruby
class GetWeatherInput < Anthropic::BaseModel
  required :location, String, doc: "The city and state, e.g. San Francisco, CA"
end

class GetWeather < Anthropic::BaseTool
  doc "Get the current weather in a given location"
  input_schema GetWeatherInput

  def call(input) = ...
end
```